PR Steward, the Claude Ship beta agent from Anthropic that fixes pull requests, leaves a comment after every push it makes. The comment explains what it changed and how to undo it. Developers direct it through pull request comments of their own: `@claude` followed by an instruction steers its work, and `@claude stop` has it step back.